# Runbook: offboarding a pilot user from Claude Desktop on 3P (Google Cloud's Agent Platform)

What leaving a pilot involves depends on how the user's device authenticates to Google Cloud's Agent Platform (formerly Vertex AI). Identify the method first.

**In-app Google sign-in.** This method is active when `inferenceVertexOAuthClientId` and `inferenceVertexOAuthClientSecret` are both set. Ask the user to visit https://myaccount.google.com/connections, the third-party connections page of their Google Account, and revoke the app there. A **Sign in again** prompt in Claude Desktop shows that the app has noticed the revoked token.

**Service-account key.** Here `inferenceVertexCredentialsFile` names the full path of a service-account JSON file on the device, and the identity is a shared service account. If the user ran Code sessions over SSH to Linux or macOS hosts, those sessions used a file at the same place under the home folder on each host, so look for the key there as well.

**Both configured.** When the OAuth client ID and the credentials file are set together and `inferenceCredentialKind` is not, Google sign-in takes precedence and the file is ignored.

**Clearing the keys.** Unsetting everything doesn't necessarily leave the device without credentials. Once the credentials file key, the OAuth client keys, the Workforce Identity keys and `inferenceCredentialHelper` are all absent, the Google client library falls back to Application Default Credentials. It reads `~/.config/gcloud/application_default_credentials.json` and then tries the environment's metadata server.